**Q: Mac user. Command to fire a `claude-cli://` link from Terminal?**

Use the built-in `open` command, with the URL as its argument:

```bash
open "claude-cli://open?repo=acme/payments&q=review%20open%20PRs"
```

On macOS, `open` passes the URL to the `claude-cli://` handler that Claude Code registers, so the handler must already be on the machine. Sending anything in an interactive `claude` session registers it. A `claude-cli://` URL is a Claude Code deep link. This one asks for your local clone of `acme/payments` and carries the prompt "review open PRs" in URL-encoded form. On success, a new terminal window opens with Claude Code running and that prompt pre-filled, unsent until you press Enter.